# Infrastructure checklist: AWS resources that follow a Claude Platform on AWS workspace

Two optional AWS resources are tied to the region of a Claude Platform on AWS workspace: a PrivateLink endpoint for private VPC connectivity and a KMS key for customer-managed encryption keys (CMEK). The examples assume a workspace in `us-east-2`.

## PrivateLink endpoint

- [ ] The resource is an interface VPC endpoint.
- [ ] It is created in the workspace's AWS region.
- [ ] Its service name fits the pattern `com.amazonaws.{region}.aws-external-anthropic`, which here gives `com.amazonaws.us-east-2.aws-external-anthropic`.
- [ ] Private DNS is turned on. This makes the service's private DNS name, `aws-external-anthropic.{region}.api.aws`, resolve to the endpoint from within the VPC.
- [ ] The base URL is unchanged. SDK clients and cURL requests continue to use that hostname, which is not the same string as the endpoint service name.

## CMEK key

- [ ] The key lives in AWS KMS. Keys from Google Cloud KMS or Azure Key Vault cannot be registered on this platform.
- [ ] It is a single-region key.
- [ ] Its account and region are the same as those of the workspace it will be attached to.
- [ ] The key policy gives access to the service principal `aws-external-anthropic.amazonaws.com`.

## Where each string belongs

| String | Used in |
| --- | --- |
| `com.amazonaws.us-east-2.aws-external-anthropic` | Creating the interface endpoint |
| `aws-external-anthropic.us-east-2.api.aws` | Base URL of API requests |
| `aws-external-anthropic.amazonaws.com` | KMS key policy |